**The `[verify]` markers in my `/ai-inventory` output are meant to stay there, right?**

Yes. The `/ai-inventory` skill, the EU AI Act system inventory in the ai-governance-legal plugin of Anthropic's claude-for-legal repository, tells Claude not to strip `[verify]` tags from its outputs. The skill says of the tags that they "are not hedging — they are the point." In this skill they flag statements to be checked, for example against the current AI Act text. The skill's sample record for a resume screening tool shows the longer form of the tag inside a field:

```yaml
tier_basis: "Annex III(4)(a) — employment, recruitment selection [verify against current AI Act text]"
```

Obligation analysis that Claude does in conversation is tagged `[verify]` as well.